`agent.query` is the root span in the telemetry that Office agents send to a custom OpenTelemetry collector. The add-in emits one for each user turn, with SpanKind INTERNAL, and it sits at the top of that turn's parent/child span tree. It carries session identity, document context and MCP server status. The MCP status attributes appear only when the user signs in with a Claude account, not on Amazon Bedrock, Google Vertex AI or gateway deployments.